The action-creator skill of Anthropic's email-agent demo (claude-agent-sdk-demos repository) lists five things that belong in the action file Claude creates with the Write tool. An action file defines a one-click email operation for the demo's chat. It should have proper imports from "../types", a config that is user-specific and not generic, a parameter schema with all required fields, a handler with error handling, and clear success/failure messages. The import looks like this:

```typescript
import type { ActionTemplate, ActionContext, ActionResult } from "../types";
```